Checks come first and your wrapper code comes second when Claude calls a browser operation through the beta browser toolset (Anthropic Python or TypeScript SDK). The URL policy, the file policy, and `confirm` have already run when your pre-call code starts. That matters if you edit the input there, because the edited version isn't checked again by the SDK. Next the parent implementation is called, and your post-call code follows it. This sequence describes a driver class that overrides `execute` and calls the parent's `execute` inside it.